# Which Claude model does which job at Curative

The health insurer Curative splits its deal-making work among several agents on different Claude models. Anthropic's November 10, 2026 article about the company names the model families without version numbers.

| Agent | Model | Job |
|---|---|---|
| Gwen | Mostly Claude Opus | Works a provider deal from first outreach to signature |
| Brad | Claude Opus | Helps sell Curative's plan to employers, mainly through brokers |
| Rate reviewer | Claude Sonnet | Rules on Gwen's requests to exceed its standard rate template |
| Judge | Claude Haiku | Reads every Gwen communication before it is sent |

The two Opus agents deal with outside parties. Gwen takes inbound and outbound provider leads, and each run is limited to a single provider so that other deals cannot influence it. Brad follows up with brokers on each quote. It also helps underwriters move faster by pulling employee data out of spreadsheets that they used to scrub by hand.

The Sonnet and Haiku agents belong to the group of smaller agents around Gwen that review its rates, check its messages, answer its questions and escalate non-standard pricing to humans. When Gwen wants to go above the template, it writes out why, and the reviewer decides whether the rate makes sense. About two-thirds of these requests are cleared there, and anything non-standard goes to CEO Fred Turner. "Having a second agent review rates worked better than just giving Gwen more authority," he said.

The judge exists because of a specific failure: Gwen had copied providers on internal notes about how high it could go. A message the judge blocks is returned with the reason, which lets Gwen rewrite and resubmit it.